**Ten cents per million input tokens, with a condition attached**

One Claude API model reads a million input tokens for $0.10 and writes a million output tokens for $0.50. The low price alone is not the reason to select it, because it is meant only for simple work where speed is critical, such as sorting short comments into positive and negative. When a task fits that description, the model to request is Haiku, `claude-haiku-5-5`.